**How Sign in with Claude ID tokens are signed**

When a user completes a sign-in with Claude, the app receives an ID token that carries a signature from Anthropic. The signature exists so that the app can confirm the token is real before it relies on anything inside it. Two signing algorithms are available, ES256 and RS256, and every token is signed with one of them.

ES256 is the starting point for every app. Anthropic goes on signing with ES256 until someone switches that app to RS256 in the Claude Console. A newly integrated library or identity service therefore meets ES256 tokens first, and it has to be able to verify them unless the app is switched.

It helps to separate two kinds of configuration that look alike. The **ID token signing algorithm** setting in the Claude Console controls the signer: it is the only thing that changes which algorithm Anthropic uses for the app's tokens. An algorithm option in a library or service controls the verifier: it determines what that software is willing to accept and has no effect on what Anthropic issues. Telling a library to expect RS256 does not cause RS256 tokens to arrive. If the Console still says ES256, the tokens remain ES256 and the two sides disagree.

Signing in with Claude is a Beta Service, meaning prerelease software provided under the developer's agreement with Anthropic. Endpoints, parameters, and behavior can change while the beta lasts, and the feature might not be suitable for production use.